Rashid's smoke test times out waiting for a file whose name begins with `session_`. When he lists the directory, Claude's answer is there, in a file whose name begins with `cse_`.

Both names refer to one session. In a Claude Code self-hosted environment (public beta, Team and Enterprise plans), the `CLAUDE_CODE_REMOTE_SESSION_ID` variable is exported in `cse_...` form, while the dispatch CLI prints the same ID in `session_...` form. Only the prefix differs. The Stop hook that captures replies on the test runner should convert the prefix before naming the file:

```sh
sid=$(printf '%s' "${CLAUDE_CODE_REMOTE_SESSION_ID:-}" | sed 's/^cse_/session_/')
[ -n "$sid" ] || exit 0
```

With that conversion, the hook writes to `$E2E_REPLY_DIR/$sid.txt`, which matches the session ID Rashid's script received when it created the session.